**Claude Haiku 5.5: request features that can return a 400 error**

Claude Haiku 5.5 (`claude-haiku-5-5`) can reject code written for Claude Haiku 4.5. Each of these can return a 400 error:

- Manual extended thinking, set with `budget_tokens`
- The sampling parameters `temperature`, `top_p`, and `top_k`
- Assistant message prefill

Thinking blocks add another case. A request that sends them back after a change to `system`, `tools`, or earlier turns of the conversation can also fail with a 400 error.